# Decision guide: where to look for evidence when Claude apps gateway requests fail

Two failures that reach signed-in Claude Code developers leave their traces in different places. Let the status code choose the starting point.

**If the developer reports `431`, skip the gateway's logs.** The Claude apps gateway produces no log line and no audit event for a request refused over header size, so an empty search proves nothing. Check these facts instead:

- The developer's group memberships in the identity provider, since belonging to many groups is what triggers the error after sign-in.
- The gateway version, since releases before v2.1.284 refuse headers above 16 KiB.
- The `limits.max_request_header_bytes` key, which sets the ceiling when present. Without it, the ceiling from v2.1.284 onward is 256 KiB of headers in total.

**If the proxy returns `504` after a long thinking pause, read the proxy log and a Claude Code debug file.** This branch assumes an upstream other than `provider: anthropic`. The telltale pattern is one or two requests lasting roughly 12.5 minutes before the errors begin. At default settings, that is when Claude Code ends a stream that delivered `message_start`, its first response event, and then nothing except pings. It re-sends without streaming and retries, and a slow reply meets the proxy's timeout.

For confirmation, have a developer repeat the failing turn under `claude --debug-file ./claude-debug.txt` and search the file for this line:

```text
Error streaming, falling back to non-streaming mode: Stream idle timeout - no chunks received
```

A match means that `CLAUDE_STREAM_IDLE_TIMEOUT_MS` needs raising in a gateway policy.